When a masking pattern finds no secret in a credential file, Claude Code's default (`"warn"`) lets sandboxed commands read the real file. A pattern that could miss calls for `"deny"`, which blocks the file, while `"error"` halts sandbox setup pending a configuration fix. A block can't hold if filesystem isolation is off or `sandbox.filesystem.allowRead` opens the path again, and in those cases `deny` acts as `error`. The choice covers empty results from both `extract` and `decode`, and it is made with `onExtractNoMatch` on a `mask` entry of `sandbox.credentials.files`, as in `"onExtractNoMatch": "deny"`.